While sketching how newcomers register through a connector in Claude, an engineer on a fitness coaching app draws a single authorization round trip and can't decide which side asks for what. The sketch is missing a request. Signing in with Claude from a connector (in beta) involves two separate requests, one nested within the other.

The outer one is Claude's request. It goes to the fitness app's authorization server and asks for access to the person's account there. The inner one is the app's own sign-in request. It goes to `auth.claude.com` and asks who the person is, and the person approves it on Claude's approval page. The engineer's diagram therefore needs arrows in both directions: Claude asking the app for access, and, inside that exchange, the app asking Claude for identity.